Office hours and LMS integration are two elements of a structured Claude Cowork training program. Office hours are weekly or biweekly drop-in sessions where users bring real work and get hands-on help from champions, the enthusiastic adopters who support their peers. LMS (learning management system) integration packages training into trackable courses. With those courses, an organization can monitor completion rates across departments and identify teams that need additional support.